**A teammate suggested copying the digest out of the Helm error into our command. The error is `chart reference digest mismatch`, and we're installing an MCP tunnel for Claude Enterprise. That's the quickest fix, right?**

Don't do that. The digest that the registry reports in the error can belong to a replaced chart, so it isn't a value to trust. Look at two things in your Helm command, the chart version and the digest, and compare both with your own records or with the MCP tunnel releases list. If one of them differs, that is the value to correct. When both turn out to be right and Helm still stops, contact your Anthropic account team.